`stop_reason` and `status: truncated` are fields that a Claude eval harness records on result rows that did produce output. Each such row carries `stop_reason`. If the response hit the `max_tokens` limit, the row is also marked `status: truncated`. That marker lets the eval count and display a clipped answer without averaging it into the score as a wrong one.